**Running a workshop tomorrow. Can someone give me a Claude "hello world" in C# that attendees can paste without edits?**

This `Program.cs` compiles as written against the Anthropic C# SDK:

```csharp
using System;
using Anthropic;
using Anthropic.Models.Messages;

AnthropicClient client = new();

var message = await client.Messages.Create(new MessageCreateParams
{
    Model = "claude-opus-5-6",
    MaxTokens = 1024,
    Messages = [ new UserMessageParam { Content = "Hello, Claude" } ],
});

Console.WriteLine(message);
```

It has three `using` lines, a client, one awaited request to the `claude-opus-5-6` model with a 1024-token cap, and a print statement. Have attendees prepare the project with `dotnet new console` and `dotnet add package Anthropic`, paste the file, then use `dotnet run`. The bare `new()` client picks up credentials from the environment, such as `ANTHROPIC_API_KEY`, so nobody has to type a key into the code.